**IT disabled a departing employee in our identity provider, yet she still shows up among our Claude Enterprise members. Did it fail? Should we have just removed her from Claude instead?**

It worked as expected. When a Claude Enterprise organization requires single sign-on, disabling the account in the identity provider stops new sign-ins, but it doesn't take the person off the member list. That is why the Admin API's `GET /v1/organizations/users` still returns her.

Removal by itself has a different gap. If you remove a member while their identity provider account stays active, automatic provisioning can add them back the next time they sign in. Since her account is already disabled, you can now remove her to clear the listing. If your identity provider manages membership (SCIM), that removal has to be done in the provider.